The plan mode play in Claude Academy's AI-native SDLC playbook, which starts Claude Code sessions with a written plan, is measured with two kinds of indicator. Leading indicators are the share of changes that merge from the first implementation pass and the time from plan approval to merged PR, with the data taken from PR metadata. Lagging indicators are rework cycles per change, also from PR metadata, and how often the merged diff still matches the committed `plan.md`.